**Enforcement without prior notice**

Anthropic may act without giving prior notice when it enforces the credential rules stated for the Claude Science desktop app, which has since closed. Those rules limit both who and what: only purchasers of a Claude Pro, Max, Team or Enterprise subscription are the intended users, and the intended purpose is ordinary use of Claude Science and other native Anthropic applications. The method they govern is OAuth authentication, by which the app authenticated with Anthropic's servers using OAuth tokens.